Output-token share and turns per task are two figures that a developer wants before comparing Claude models and effort levels on cost. A separate batch of eval runs isn't needed to get them. An eval-driven cost search begins by repeating the unchanged baseline to learn how large a difference must be before it can be trusted (the noise bar), and both figures can be pulled from those same transcripts. They feed the round-0 diagnostic of the model×effort walk.